**Q: Since tool search runs on Anthropic's side, I figure it builds a stored index of my tool definitions, which would rule out zero data retention. Correct?**

That isn't how it works. The tool search tool on Claude Platform, the server-side tool that finds and loads tools from your catalog on demand, is eligible for zero data retention (ZDR). Anthropic does run the search, but it operates in memory on the tool definitions included in that particular request. This happens per call, and once the response is returned nothing is kept. One condition comes with the eligibility: restrictions apply to Covered Models, so check whether the model you plan to use falls in that category.